Most replies in a home-renovation planning chat arrive promptly, but late in a long session one reply takes noticeably longer. The app uses compaction on the Claude API, which replaces older turns with a summary the model writes on the server, and it is set to trigger at a token threshold.

That trigger explains the pause. The request that crosses the threshold writes the summary first, so the homeowner who sent that message waits for it.

Where an on-demand form of compaction is offered, the app can avoid the pause. It sends a separate request in the background while there is still room in the context, that request returns the summary, and no user turn waits. The developer should confirm the on-demand form is available, and test recall on an eval, because either form changes what the model sees.